# Code Review: Dynamic Client Registration Fallback in an MCP CLI Tool

The change under review adds a fallback to a command-line Model Context Protocol (MCP) client. It uses Dynamic Client Registration, which obtains an OAuth client ID without user interaction and is deprecated as of protocol version `2026-07-28`. The change registers once without setting `application_type`, saves the returned credentials under the MCP server's name, and exits if registration fails.

**Blocking: `application_type` is missing.** MCP clients MUST specify an appropriate value during Dynamic Client Registration. Left out, it defaults to `"web"` on OpenID Connect (OIDC) servers, which can clash with native-style redirect URIs. No branching on server type is needed, because non-OIDC servers safely ignore the parameter.

**Use the native value.** CLI tools count as native applications, along with desktop applications, mobile apps and locally-hosted web applications reached via `localhost`. These SHOULD send `application_type: "native"`. The value `application_type: "web"` is what remote browser-based applications served from a non-local host SHOULD send.

**Blocking: the storage key is wrong.** A client that persists dynamically registered credentials, or uses pre-registered ones, MUST tie them to the authorization server that issued them, keyed by its `issuer` identifier. The MCP server's name doesn't satisfy this.

**Blocking: nothing handles a new authorization server.** If updated protected resource metadata shows that the authorization server has changed, the tool MUST NOT reuse credentials from a different authorization server, and it MUST re-register with the new one.

**Optional: add a retry.** A rejected client MAY try again with an adjusted `application_type`, or with redirect URIs that conform to what the authorization server requires for the given application type.